# Message Batches and the Workspace spend limit

Message Batches, the groups of Messages requests that Claude's Message Batches API processes asynchronously, might go slightly over the spend limit configured for a Workspace in the Claude Console. The cause is the high throughput and concurrent processing of batches. A Workspace spend limit is therefore not an exact ceiling for batch usage.